While setting up a Pinecone index for a shopping assistant built on Claude, a freelance developer named Ines stalls at one argument: how many numbers each stored vector should have. She is about to pick a round figure.

The number comes from the embedding model. In the Claude Cookbook's February 2024 Python notebook "Retrieval-augmented generation using Pinecone," the embeddings are made with Voyage AI's `voyage-2` model, whose dimensionality is 1024, so the index dimension is set to 1024.

```python
from pinecone import Pinecone, ServerlessSpec

pc = Pinecone(api_key=PINECONE_API_KEY)
spec = ServerlessSpec(cloud="aws", region="us-west-2")
index_name = "amazon-products"

pc.create_index(
    index_name,
    dimension=1024,  # dimensionality of voyage-2 embeddings
    metric="dotproduct",
    spec=spec,
)
```

The same call names the index `amazon-products`, sets the metric to `dotproduct`, and passes the cloud and region specification. Since Ines also plans to embed with `voyage-2`, she uses 1024.